**The part after `@` in a Claude Code plugin id**

In a Claude Code plugin id such as `my-plugin@my-marketplace`, the text following `@` identifies the marketplace that offers the plugin. It comes from the top-level `name` field of that marketplace's `marketplace.json`. Only letters, digits, dots, underscores, and hyphens are allowed there, the first character has to be a letter or digit, and two dots in a row (`..`) are not permitted. Reserved marketplace names are also off limits. Plugins can't be installed from a marketplace whose identifier breaks the character rules, which is why `claude plugin validate` fails values like `-tools` or `acme..tools`.